**Why a review ran for one pull request and not another**

On a public repository, a pull request from a branch in that same repository can be reviewed by a Claude Code GitHub Action workflow, while one opened from a fork is not. The cause is a GitHub rule about secrets: runs triggered by fork pull requests on public repositories do not receive them. That includes the stored credential that the `anthropics/claude-code-action@v1` step references.